An IT administrator is leaving a ski resort, and a developer generates handover notes for the successor. The script puts every Claude security control with an empty sign-off record under the heading "Never reviewed by anyone." The outgoing administrator objects that the heading claims too much.

The objection is sound. In the Security posture results of Claude Platform's Compliance API (`GET /v1/compliance/organizations/{organization_id}/security_posture`), the sign-off record is a control's `attestation` field, and a `null` there does not prove that nobody attested, because the response does not show every attestation. The field is also always `null` while the control's `status` is `descriptive`, `not_applicable` or `not_evaluated`.

The script can leave controls with those three statuses out of this list, retitle the remainder "No attestation shown in the response," and print each control's `status`, the reason for its result, next to the name.